**When does the five-minute clock on a cached Claude prompt actually begin? Some of our generations take a while to finish.**

It begins when the request starts, so time spent generating the response already counts against the entry's 5-minute lifetime.

That sets the schedule for keep-alive requests, which replay the previous Messages API request with `max_tokens: 0` to renew the cache. Record the start time of each real request and send the first keep-alive no later than 4 minutes after it. Repeat every 4 minutes. Stop when the next turn arrives or the session ends. For example, if a request starts at 10:00 and its response finishes at 10:02, the first keep-alive is due by 10:04, then 10:08, and so on.